**Q: In normal prompts I show Claude sample inputs and outputs. Does that carry over to Agent Skills, or are Skills instructions only?**

It carries over directly, and Skill authors call it the examples pattern. You include input/output pairs in the Skill just as you would in regular prompting. Reach for it when the quality of the output depends on Claude seeing what a good result looks like. Examples communicate the style you want, and the level of detail, more clearly than descriptions do on their own. A Skill that writes commit messages, for instance, can pair a plain description of a code change with the finished message for that change, repeated over a few different cases.